Penalties are part of the research for two common employment questions. On meal and rest breaks, Claude is to look up the state's rule and whether missed breaks trigger penalty pay. On final pay, it is to look up the state's deadline, check for waiting-time or late-pay penalties, and find out whether the timing changes when an employee resigns as opposed to being terminated, as it reportedly does in many states. Both instructions, and that claim about the states, come from wage-hour-qa, a skill in the employment-legal plugin of Anthropic's anthropics/claude-for-legal repository.